**What happens when the browser Cowork is supposed to use isn't available? Does the task just fail, or does Claude quietly swap?**

Claude doesn't swap quietly; it tells you either way. Claude Cowork can use the built-in browser in the Claude Desktop app or the Claude in Chrome extension, and what follows depends on how the browser was chosen.

If the unavailable one is simply your preferred browser from **Settings > Cowork**, Claude lets you know and continues with the other browser. If you asked for a specific browser by name, for example telling Claude to use Claude in Chrome, and it isn't available, Claude tells you and asks before using the other one.